A junior analyst keeps getting drafts returned because the discussion of past results opens with vague adjectives and never points to an exhibit. The initiating-coverage skill, in the equity-research plugin of Anthropic's anthropics/financial-services repository, gives Claude a short standard for that kind of chapter. In Task 5 (Report Assembly), the Financial Analysis section is the first of the quantitative sections that interpret the financial model, and it runs 1,200-1,800 words. It has four requirements. It analyzes historical performance using the model. It discusses trends in revenue, margins and cash flow. It references specific charts and tables. It leads with numbers. Applied to the analyst's draft, that means putting the figure first and naming the chart or table that shows it.